Twelve browser tabs of Anthropic documentation are open on the laptop of a city parking-permit chatbot's only engineer. He has one afternoon to put a number on possible Claude API savings and cannot tell which reading is mandatory.

The cost-optimization workflow (`/claude-api cost-optimize`) makes two pages compulsory before anything is sized: the platform guide "Optimizing for cost and intelligence" and the Pricing page. The guide carries Anthropic's measured results and their per-model figures, which change with each model release, and the Pricing page supplies the per-model rates.

The cookbook "Cost optimization on the Claude API" and the Usage and Cost Analytics API docs can stay closed until he needs the full write-up or the schemas. One conditional page remains: if his plan ends up editing history, `system`, or `tools`, the Preserved thinking page becomes required too.